**Identifying the organization whose approval changed**

To know which organization's approval of a parent's Centralized Management setup changed, a reader of the Claude Compliance API activity feed should rely on the organization's UUID rather than the deprecated "org_01HX..." style identifier. On the `parent_organization_centralized_management_organization_updated` activity, that means reading `target_organization_uuid` in place of `target_organization_id`. Older entries from `GET /v1/compliance/activities` can lack the UUID, because it is not set on events recorded before the field was introduced.